On Monday a team lead finds that the contractors' daily ceiling is half what it was on Friday. Three admins hold keys, and none of them remembers touching it. Marcus starts scrolling through chat history for clues.

The Claude apps gateway already has the answer. Its admin API serves the spend-limit mutation trail, a record of changes made to caps:

```
GET /v1/organizations/spend_limits/audit
```

The response shows who changed which cap, with before/after snapshots, so Marcus can compare the old value with the new one. Events are ordered newest first, which puts a weekend edit near the top. Each mutation is attributed to `admin-key:<id>` or `oidc:<sub>`, identifying the admin key or the signed-in user behind it. The endpoint accepts `limit` and `after_id` as query parameters when he needs to look further back.